**Finding out which Claude Code session ran a script**

*Q: I'm new to this. Claude runs my build script several times a day from different sessions, and I'd like the script's log to say which session started it. Do I have to pass an ID in myself?*

A: No, Claude Code does that for you. It automatically sets `CLAUDE_CODE_SESSION_ID` to the current session's ID in Bash and PowerShell tool subprocesses, hook command subprocesses, and stdio MCP server subprocesses. Your script only has to read it:

```bash
echo "build started by session $CLAUDE_CODE_SESSION_ID" >> build.log
```

For Bash, PowerShell, and hooks, the value equals the `session_id` field in the JSON input that hooks receive, so logs from those places line up. In those three contexts it is also updated when you run `/clear`.